An event planner, Beatriz, finishes this year's conference and wants to put its Claude workspace away until next spring. She starts writing down who had which role, assuming she will need to invite everyone again. She also assumes that shelving it will cut off a colleague who has moved to other work.

Both assumptions are wrong. On Claude's Team and Enterprise plans, archiving a shared classic project doesn't reset its sharing permissions or remove members. All members, permission levels and project knowledge are preserved, and everything is restored exactly as it was when the project is unarchived, so her list is unnecessary. Archiving is therefore not a way to revoke access. To take the colleague off the project, Beatriz must remove them in the project's sharing settings, either before or after archiving.